A newsroom's fact-checking assistant has web search tools available, but Claude Opus 4.8 keeps judging claims without using them. The prompt says only "You are a fact-checker" and never mentions search.

Claude Opus 4.8 leans toward reasoning over tool calls. Raising the effort parameter increases tool usage, and the prompt offers a second lever: instruct the model explicitly about when and how to use its tools. For unused web search tools, that means clearly describing why and how the model should search. The newsroom might write:

```text
Claims in these drafts often concern recent events, so check them with web search before giving a verdict. Search for each name, date and figure separately, and report what the results say.
```

That example gives Claude Opus 4.8 a reason for searching, the moment to do it, and a method to follow.